A monitoring rule that expects immediate notice when Anthropic views or preserves your Claude Platform content rests on a wrong assumption. The record of such an action may arrive in the Compliance API feed as much as 2 business days after the access or preservation took place. Do not use this feed for real-time alerts. The events subject to this window are `anthropic_access` and `cmek_preserve`, both written by Access Transparency.